# Briefing: Reviewing a Zoom CoBrowse SDK Design

**Basis.** The points in this briefing are drawn from the Zoom plugin, a partner-built Claude plugin published in the anthropics/knowledge-work-plugins repository on GitHub. Its cobrowse-sdk skill includes a "Common Issues" file with quick diagnostics and symptom-and-fix advice for Zoom CoBrowse SDK integrations, in which a customer shares a session and an agent joins it with a PIN.

**Server scope.** The file recommends a short list of server responsibilities: minting tokens, routing, and, optionally, auditing. A reviewer should question any "session creation" semantics added on the server, because the SDK already owns them and the advice is to avoid inventing them.

**PIN presentation.** Users should see exactly one primary PIN, with the clear label "Support PIN". Provisional or debug PINs should not reach users at all. Where the agent page is opened through a `?pin=...` link, freshly generated links are preferred and stale bookmarks are to be avoided.

**Agent joining.** The Zoom-hosted agent desk can fail with error `30308` and the text `Cobrowse code not found`. Three of the recommended fixes concern timing and freshness:

- The customer session must be active and unexpired before the agent joins.
- The PIN used should be the latest one emitted by the SDK's `pincode_updated` event.
- The agent should re-enter a fresh PIN taken from a newly started customer session.

A design passes these checks when its server role is narrow, its screen shows one labeled PIN, and its agents join with a current PIN from an active session.